A recipe assistant remembers each household's tastes across conversations, and every conversation runs in a throwaway container. Its developer is adding host volume mounts, worried that the agent's notes will disappear when the container does.

Those mounts are unnecessary. In Claude Managed Agents self-hosted sandboxes (beta), the notes live in a memory store, which Anthropic holds as the source of truth. The SDK's `EnvironmentWorker`, running inside the per-session container, downloads each attached store to a directory under `/mnt/memory/` and uploads the agent's changes before the sandbox exits.

The image needs a writable `/mnt/memory`, so that the worker can create each store's directory. The memory directories need not be bind-mounted to the host. Discarding the sandbox also leaves nothing to clean up afterward. The upload depends on the worker getting to run its teardown, so an early stop should arrive as a signal that the entrypoint converts into cancellation.